The URL https://platform.claude.com/cookbook/latency-optimization-latency-optimization leads to a cookbook that Anthropic publishes under the title "Latency optimization on the Claude API". As the title indicates, its subject is latency optimization, meaning the work of cutting the time that an application built on the Claude API takes to complete a task. The address is on the platform.claude.com domain under the `/cookbook/` path, and the phrase `latency-optimization` appears twice in its final segment.